An engineer in Dublin picks up the rotation from a teammate in San Francisco and reads "fixed last night" in a chat message. He cannot tell whose night is meant. A report written to the handoff report template of the `oncall-handoff` skill, in the claude-tag-oncall plugin for Claude Tag, uses absolute times with a timezone. The report header builds this in:

```
Oncall handoff: <rotation> — <start> to <end> <tz>
```

Incident blocks likewise give `<start>`–`<mitigated>` `<tz>`, and a report on a window that is not yet over is marked "partial, as of HH:MM TZ". The same writing rule governs names, which appear as plain text with no @-mentions. The owner of an open item, for example, is written as a plain-text name or team.